**The `slack_channel_id` parameter on List Slack Channels**

`slack_channel_id` can be passed as well to List Slack Channels, the Claude Tag endpoint in Anthropic's beta Organization API that lists one Slack workspace's set-up channels:

```
GET /v1/organizations/claude_tag/slack_channels
```

It turns the listing into a lookup of one channel by its Slack identifiers. The response's `data` then holds that channel, or is empty when the channel is not set up for Claude Tag. The `limit` and `page` parameters are ignored on such a request.